Organizations that Anthropic has verified through one of its verification programs, such as the Cyber Verification Program, can get a model with the same capabilities as Claude Fable 5.2, at identical prices and with identical specifications. This restricted-access model is Claude Mythos 5.2. Without verification it is not offered. To ask for Claude Mythos 5.2, an organization contacts its account team or submits an application to whichever verification program covers its use case.